At a ski resort, a lobby kiosk displays Claude's answers as they stream in. The developer's event handler keeps the text and discards the opening event. The developer has asked the Claude API to explain prompt cache misses and keeps searching the end of the stream for the explanation, without success.

The result was in the discarded event. With cache diagnostics, the feature that compares consecutive requests and reports where they diverged, a streamed response carries `diagnostics` on the `message_start` event. That event holds the full field, which is `null`, `{"cache_miss_reason": null}` for a comparison still running, or `{"cache_miss_reason": {...}}` with a reason attached.

The handler should read `diagnostics` when `message_start` arrives. The request itself includes the `diagnostics` object on every turn, with `previous_message_id` set to the previous response's `id`, or `null` on the first turn.